A team that uses Windows laptops can still work with Claude Code self-hosted environments, the Team and Enterprise public beta that runs cloud sessions on an organization's infrastructure. Developers launch sessions from claude.ai in a browser, so their workstation's operating system doesn't matter. The restriction falls on whatever executes the sessions, which has to be a Linux or macOS host or container. Where only Windows is at hand, a Linux container is the place for the process, since Windows is unsupported as a runner host.